**What exactly is Charlotte AI, and what does it have to do with Claude?**

CrowdStrike® Charlotte AI™ is CrowdStrike's agentic security analyst. It delivers agentic capabilities across CrowdStrike's Falcon platform. The connection to Claude is twofold. Charlotte AI is powered by Claude, and it has a listing on the Claude Marketplace, where it appears under the label "AI-native Cybersecurity Platform | Powered by Claude". The product belongs to CrowdStrike, so the Falcon platform is where its capabilities are delivered. The listing sums up the product in one line: "Accelerate outcomes with autonomous intelligence fueled by world-class expertise."